**Same retention for Access Transparency events on the Activity Feed and in the transparency log? Also, can we remove or correct an entry?**

The two differ. On the Claude Compliance API Activity Feed, Access Transparency events fall under the feed's own retention period, which is 6 years. The transparency log, the beta feature that holds a signed and append-only record of those events, has no expiry at all.

Removing or correcting an entry is not possible. All of the transparency log endpoints are read-only, which leaves customers no operation for deleting an entry or amending its contents.